**Q: If I tell Claude "pay [name] $500 for [work]" with the Wingspan plugin installed, the money goes out to the contractor, doesn't it?**

No, nothing is paid. A request like that is what the plugin's `creating-draft-payables` component is meant for, and that component creates a draft payable in Wingspan. A payable here means a new payment obligation to a contractor, and its description states plainly: "Nothing is paid." The same component covers requests such as "log a payment" and "record these payments". The plugin's listing in the Claude marketplace also says that payments are logged as drafts, with a preview before anything is written.